Unfiltered, the legacy Claude Enterprise report `GET /v1/organizations/analytics/usage_report` counts tokens across all models and all products. Narrowing it to certain Slack channels takes `slack_channel_ids[]`, and narrowing it to certain people takes their tagged user IDs in `user_ids[]`. A subset of product surfaces goes in `products[]`, and a subset of models goes in `models[]`. These filters, like every array parameter on the endpoint, hold no more than 100 items. `CHANNEL_ID` in the example stands for a Slack channel's ID.

```http
GET /v1/organizations/analytics/usage_report?starting_at=2026-03-01T00:00:00Z&slack_channel_ids[]=CHANNEL_ID
```